# When to save the output of batched Claude requests

Copying results to your own storage soon after a batch finishes avoids losing them. The deadline is 29 days, counted from the batch's creation rather than from its completion. Past that point you can still look at the batch, though the download is gone. This retention period applies to every Message Batch made with the Message Batches API on Claude Platform.